**Waiting for a mention or running right away**

A workflow built on the Claude Code GitHub Action can either respond when someone writes the trigger phrase or get to work without any mention. The first behavior is called interactive mode and the second automation mode. The Action works out which one applies by looking at the workflow itself. To have Claude wait, leave out the `prompt` input. To have it run on the workflow's event, provide one, as this step does:

```yaml
- uses: anthropics/claude-code-action@v1
  with:
    anthropic_api_key: ${{ secrets.ANTHROPIC_API_KEY }}
    prompt: "/skill-name"
```

The presence or absence of `prompt` is what selects the mode.